Before letting her team run a task refresh, an engineering lead wants to know what happens, and in what order, when someone asks Claude to bring the list up to date.

In the productivity plugin from Anthropic's knowledge-work-plugins repository, running `/productivity:update` without options uses the default mode of the `update` skill, which lays out seven steps for Claude:

1. Load current state.
2. Sync tasks from external sources.
3. Triage stale items.
4. Decode tasks for memory gaps.
5. Fill gaps.
6. Capture enrichment.
7. Report.

"Memory" is the plugin's record of the user's people, projects and terminology. The final report summarizes changes to tasks and to memory, as in the skill's example:

```
Update complete:
- Tasks: +3 from project tracker (e.g. Asana), 1 completed, 2 triaged
- Memory: 2 gaps filled, 1 project enriched
- All tasks decoded ✓
```